Priya maintains an internal wiki for her team's developer tools. She wanted a full list of the ways Claude Code can be adjusted at launch, so she ran `claude --help` and pasted the output into a page titled "All startup options." A teammate then showed her a working script that used an option missing from her list.

Claude Code's behavior is customized with command-line flags, which are options typed after the `claude` command. For example:

```bash
claude --add-dir ../apps ../lib
claude --append-system-prompt "Always use TypeScript"
```

The gap in Priya's page has a simple cause: `claude --help` doesn't list every flag. A flag that is absent from the help output can still be a valid Claude Code flag. She retitled her page to say that the help output is a partial list.